The Chess Analysis plugin for Claude has two components listed under "What's included" on its marketplace page. One is Pagespool for Stockfish, which connects to api.pagespool.com; Stockfish is the chess engine that checks the moves of a game. The other is named chess-analysis and is meant for use when someone wants a finished chess game reviewed or analyzed.